The lifecycle entry for Claude Mythos 5.1 (`claude-mythos-5-1`) has three parts:

| Item | Value |
| :---- | :---- |
| Released | September 1, 2026 |
| Status | Active (verification required) |
| Retirement | Not sooner than September 1, 2027 |

"Verification required" means that only organizations verified through Anthropic's verification programs can use the model. The retirement value is an earliest possible date, one year after release, and it does not say that the model shuts down on that day.